**The `"refusal"` stop reason and its optional category**

`"refusal"` is the `stop_reason` value that marks a Claude Opus 5.6 response cut short by a safety classifier. The Claude API delivers it inside a normal response, so an application finds it by reading `stop_reason`.

```text
stop_reason: "refusal"
```

A second field, `stop_details.category`, names the category, but only when the refusal has one. Code shouldn't assume that it's always filled in. Java and PHP spell the field `stopDetails.category`, while C# and Go spell it `StopDetails.Category`.